Which organization webhook endpoint gets a new signing secret is decided by the URL of the Claude API request. The endpoint's ID goes between `/v1/organizations/webhooks/` and `/regenerate_signing_secret`, as a string no longer than 2048 in length. A shell script can supply it from a variable, as in `/v1/organizations/webhooks/$WEBHOOK_ENDPOINT_ID/regenerate_signing_secret`. That slot is the path parameter `webhook_endpoint_id`, and this beta call, which needs `anthropic-beta: webhooks-2026-10-07`, has no other path parameter.